`enabledInChat` is the field that the portfolio-rebalance-review skill, in Anthropic's Claude for Financial Advisors plugin, tells Claude to read when the `ListConnectors` tool returns entries, in preference to `connected`. An entry showing `connected: true` with `enabledInChat: false` describes a connector that is authenticated but switched off for the current chat. Claude should tell the advisor they can enable it in that chat rather than report it as unconnected. A `connected` value that is missing or `null` means the status is unknown, not that the system is disconnected.